**Making SPIRE tokens name the discovery provider as issuer**

Suppose the trust domain is `prod.example.com`, the SPIRE OIDC Discovery Provider is public at `https://oidc-discovery.prod.example.com`, and workload tokens (JWT-SVIDs) should last five minutes. To federate with the Claude API, SPIRE Server must issue tokens that name the provider's public URL as their issuer. These values go into `trust_domain`, `jwt_issuer` and `default_jwt_svid_ttl` in the `server` block of `server.conf`, with unrelated settings omitted here:

```text
server {
    trust_domain         = "prod.example.com"
    jwt_issuer           = "https://oidc-discovery.prod.example.com"
    default_jwt_svid_ttl = "5m"
    # ...
}
```